Priya, a wedding photographer, wants Claude to have a reusable kit for touching up pictures. "Something for editing images" is all she has said so far, which is too vague to build from.

The skill-creator guide in the plugin-dev plugin (anthropics/claude-plugins-official) illustrates Step 1, understanding a skill through concrete examples, with an image-editor skill. A skill is a package of instructions and resources that extends Claude's capabilities. The guide's sample questions fit Priya's case:

- "What functionality should the image-editor skill support? Editing, rotating, anything else?"
- "Can you give some examples of how this skill would be used?"
- "I can imagine users asking for things like 'Remove the red-eye from this image' or 'Rotate this image'. Are there other ways you imagine this skill being used?"
- "What would a user say that should trigger this skill?"

Her answers establish scope, real usage and trigger wording.